`axt-verify`, Anthropic's open-source verifier for the Access Transparency transparency log (beta), rebuilds only those leaf versions that were defined when a given release shipped. A leaf version is the fixed set of event fields that goes into a log entry. Every release rebuilds version `0x01`, while version `0x02` needs `v0.2.0` or later. Assume your log can begin writing a new version at any moment after a release that rebuilds it is published, and install that release as soon as it is out.